Don't count on `system.message` events being on just because a self-hosted Claude Managed Agents server accepts a model newer than its release. The server leaves them off by default for such a model, whether calls go to the Claude API, Amazon Bedrock, Claude Models on Google Cloud (Google managed), Microsoft Foundry or your own model gateway. Before you turn the events on, look at the model entry setting named `system_message_supported`.